Guidance on writing a report query, or on using the Eulerian platform in general, can come from Eulerian's official documentation by way of a question asked to Claude in natural language. This documentation feature is part of the Eulerian Marketing Platform MCP, the Claude marketplace integration for Eulerian Technologies accounts, which counts `how_to_query_flat_aggregate_batch_reporting` and `ask_documentation_account` among its listed tools.